**Q: The init message says `apiKeySource: "none"`, so I figured my TypeScript Agent SDK session isn't authenticated. Should I treat that as a login failure?**

No. The `apiKeySource` field on the `SDKSystemMessage` init message reports where the session's API key came from, and `none` says that no API key is in use. The session authenticates by another route, for example a claude.ai login, a bearer token, or a cloud provider.

Sessions that do use an API key show one of the other three values that Claude Code reports: `ANTHROPIC_API_KEY` for the environment variable, `apiKeyHelper` for a key returned by your `apiKeyHelper` command, or `/login managed key` for the key stored when you logged in with a Claude Console account.